**Q: Is picking Claude Platform versus Claude Enterprise for an MCP tunnel about how my server is hosted? I assumed that one of them suited certain network setups better.**

The choice follows from where you want to use the server. An MCP tunnel gives Claude a path to a private Model Context Protocol (MCP) server, and you choose the product in which Claude will be using it.

If the server is for an app or agent that you build with the Messages API or Claude Managed Agents, choose Claude Platform, where MCP tunnels are in research preview. If it is for your organization's members working in claude.ai, choose Claude Enterprise, where tunnels are available. Wanting the server in both places means getting access and setting up a tunnel for each product.